**The three index fields of `search_result_location`**

`search_result_index`, `start_block_index` and `end_block_index` work together in a `search_result_location` citation, the object the Claude Messages API returns when an answer cites a `search_result` block you supplied. All three are integers. The first names which search result in the request is being cited. The other two then mark a slice of that result's `content` array of text blocks.

```json
{
  "search_result_index": 1,
  "start_block_index": 0,
  "end_block_index": 1
}
```

These values mean the second search result, first text block.